**One-word answers, tight cap, and sometimes nothing comes back**

*I ask Claude Haiku 5.5 yes/no questions and keep `max_tokens` very low, since the reply is a single word. Some responses show `stop_reason: "max_tokens"` without any text. How can one word overflow the limit?*

The word probably isn't what filled it. Claude Haiku 5.5 runs adaptive thinking by default, even when the request omits `thinking`, and thinking tokens count toward `max_tokens`. With a small limit, the model can spend the whole allowance on thinking and stop before it writes any text.

You have two fixes. Raise `max_tokens` so that there is room for both the thinking and the answer, or choose a lower level in `output_config.effort` so that the model thinks less and leaves more of the limit for the reply.